# Self-test: true or false on Resumable Messages

Judge each statement about Claude Platform's Resumable Messages feature, then read the answer.

**"Only streaming requests can pause."** False. A request that enables the feature can pause whether or not it streams.

**"The feature is covered by beta terms."** True. It uses the beta header `resumption-2026-10-08` and is provided under the customer's agreement with Anthropic (the Commercial Terms of Service, for example) together with the Beta Services section of the Service Specific Terms.

**"A Converse call on bedrock-runtime can use it."** False. Amazon Bedrock (bedrock-runtime) offers it through InvokeModel only. Neither that option nor Amazon Bedrock offers it in AWS GovCloud. The beta also runs on the Claude API, Microsoft Foundry, Claude Platform on AWS, and both the Google managed and Anthropic managed forms of Claude Models on Google Cloud.

**"`claude-opus-4-8` is supported."** True. The other thirteen models are `claude-opus-5`, `claude-opus-5-5`, `claude-opus-5-6`, `claude-sonnet-5`, `claude-sonnet-5-5`, `claude-sonnet-5-6`, `claude-haiku-5-5`, `claude-fable-5`, `claude-fable-5-1`, `claude-fable-5-2`, `claude-mythos-5`, `claude-mythos-5-1` and `claude-mythos-5-2`.

**"At a `tool_use` stop with no `available` token, all tool calls are in that last response."** False. The client adds the response's `content` to the turn's `assistant` message and then handles its client tools, remembering that earlier responses of the turn can hold tool calls as well.

**"The partial block must be returned to resume."** False. After a stop at `max_tokens` or the server timeout, `incomplete_content` shows the interrupted block from its start for information only. Its items don't belong in `messages`.